On a returned `BetaOrganizationInvite`, `rbac_group_ids` is an array of strings listing the RBAC group IDs recorded on the invite for Claude Enterprise organizations. Those groups are assigned to the user when the invite is accepted. With no groups recorded, the value is an empty array. The object is the response of the Claude API's beta Create Invite endpoint, `POST /v1/organizations/invites`.

```json
"rbac_group_ids": []
```